**Asking Claude to set up a context folder structure**

A context folder structure is a set of folders, with read and write access for Claude, where Claude tracks important context about a user's work, goals and preferences. Setup happens in conversation. The user explains the goal and first asks for options, for example: "First, give me three different options for where we can create this folder." The user then asks clarifying questions and continues until Claude has created the folders. The structure need not be exactly right at the start, because changing it later is very easy.